A developer maintains an older TypeScript service that summarizes maintenance manuals for a fleet-repair shop. Its upload code sends a beta header, `files-api-2025-04-14`, and the developer wonders whether a new module needs to copy that habit.

It doesn't. Claude Platform's Files API, which stores uploads so that Messages API requests can reference them by ID, is out of beta. In TypeScript it is used through `client.files` with no beta header. The condition is the SDK version: `@anthropic-ai/sdk` must be 0.119.0 or later.

```typescript
import Anthropic, { toFile } from "@anthropic-ai/sdk";
import fs from "fs";

const client = new Anthropic();

const uploaded = await client.files.upload({
  file: await toFile(fs.createReadStream("manual.pdf"), undefined, {
    type: "application/pdf",
  }),
});
```

The developer checks the installed version first and writes the new module this way. The older code can be moved off the `files-api-2025-04-14` header.